`review-crew / mark` is a check run that the pull request review crew in anthropics/claude-quickstarts places on the head it describes. Called the mark, it states which head the crew last reviewed to the end and how many people must approve. After a later push, the crew reviews only what changed since that head. It reviews the whole pull request after a force push, after a merge into the branch (of the base, say), or when there is no mark. The classifier always reads the whole pull request.